**New on the team and lost in the Claude Console. Which page shows cache performance, which shows our limits, and is there a programmatic option?**

Three places cover those needs:

- **Usage** (`platform.claude.com/spending/api-usage`) is where you monitor your cache hit rate and use it to tune a prompt caching strategy. The rate matters because tokens read from the cache don't count toward the Claude API's default input token rate limit.
- **Rate limits** (`platform.claude.com/spending/rate-limits`) shows your organization's current limits.
- The **Rate Limits API** is the route from code. Use it to read your limits or to set limits on workspaces.